# What a label rule can and cannot defend

A security control is best judged by whom it stops. With the beta file checks of Inference hooks, a Claude Enterprise organization's AI security server can deny an upload based on its Microsoft Purview sensitivity labels. Such a rule is effective against error, for instance a member attaching the wrong presentation. It is weak against intent, because the label is text stored in the file, open to alteration or removal by anyone who can edit that file. For this reason, finding no label is never enough grounds for an allow.

Two values of `sensitivity_labels.type` show the limit clearly. The value `unreadable` reports a file that can hold a label, though Anthropic could not read one. The value `not_checked` reports a read that never happened or never finished. Either can be provoked: encrypting a file is one way to cause `unreadable`, and a file can be constructed so that the read fails. Allowing these answers therefore leaves a path around the rule.

Denying them has a price as well. Refusing `unreadable` turns away unlabeled old Office files and damaged files, along with encrypted newer Office files and PDFs that need a password or key when these have no readable label. Some encrypted files still escape it. A PDF that opens without a password normally yields `found`, and an encrypted ZIP normally yields `not_applicable`.

Refusing `not_checked` sometimes stops harmless uploads, since a read can be skipped, slow or unsuccessful. Label reads belong to the beta, and during a pause by Anthropic, files that can hold a label yield `not_checked`. In that period a denying rule refuses them, while an allowing rule admits labeled files.